# Runbook: using the Activity Feed to explain a vanished chat or file

The Activity Feed of Anthropic's Compliance API (`GET /v1/compliance/activities`) is where you check an ID that started returning 404 `not_found_error`. The activity types named here are values for its `activity_types[]` filter.

**Chat IDs.** The message is `Chat conversation not found: 'claude_chat_...'`.

1. Find a recent `claude_chat_created` or `claude_chat_viewed` activity to confirm the ID.
2. If the activity is recent and the read keeps failing, two explanations are left. The chat was hard-deleted, by a previous Compliance API call or by the organization's retention policy, or it belongs to an organization your key cannot read.

**`claude_file_...` IDs.** Both the file endpoints and the generated-file endpoints respond in this form:

```text
File not found: 0d3b8f72-6c1e-4a59-b2de-7f4c9a1e5b60
```

1. Keep the ID from your own request, since the message shows the file's underlying UUID rather than the ID you sent.
2. If the ID came from a message's `generated_files` array, look up the chat it came from instead of continuing here.
3. Otherwise, compare it with recent `claude_file_uploaded` and `claude_file_deleted` activities.
4. Search for the chat's `claude_chat_deleted` activity as well. Files removed together with a chat produce no `claude_file_deleted` entry.

**Limits of the feed.** A chat deleted by the retention policy generates no `claude_chat_deleted` activity, so an empty search does not rule out deletion. The feed also cannot bring a file back. Once a file is deleted, its content is gone, and only its activity records remain, for the 6-year retention window.